**How do I install the Agent Proxy's certs on runners and confirm they're the right ones?**

For Claude Code's self-hosted Agent Proxy (public beta), put `interception-ca.crt` and `serving-ca.crt` into each runner's system certificate authority (CA) bundle, keeping a single certificate per file.

Then compare fingerprints. Run this once per CA file, changing the file name, on the proxy's machine and again inside a container started from the runner image:

```bash
openssl x509 -noout -fingerprint -sha256 -in interception-ca.crt
```

For the CAs that the proxy's CA script generated, the runner's values must match those on the proxy's machine. If a TLS terminator fronts the proxy, its signing CA replaces the serving CA, and you check that one against the fingerprint provided by the CA's owner.